**Q: I just installed Anthropic's product-legal plugin from claude-for-legal. I assume I can skip setup and build my profile piece by piece with the customize command?**

That won't work, because `/product-legal:customize` is for adjusting a profile you already have. The skill tells Claude to start by reading two files:

```
~/.claude/plugins/config/claude-for-legal/product-legal/CLAUDE.md
~/.claude/plugins/config/claude-for-legal/company-profile.md
```

The first is the plugin's own config, and the second is the shared company profile one level up. If the plugin config does not exist, or still contains `[PLACEHOLDER]` values, Claude is instructed to say: "You haven't run setup yet. Run `/product-legal:cold-start-interview` first — customize is for adjusting a profile you already have." Run that first-run interview, then use customize for later changes.